Every month, Dana, a finance analyst at a furniture wholesaler, pastes the same two pages of notes into Claude Cowork before asking for the close report: which tabs to read, how to order the sections, how her controller likes the commentary worded. She keeps those notes in a text file on her desktop and sometimes forgets to include them.

What Dana has improvised is what Claude Cowork calls a skill. A skill is a reusable playbook, stored as a folder of files and resources, that teaches Claude to do one specific kind of work the way the user would want it done. If she packages her close-report process as a skill and installs it, the pasting stops. When she starts a task that matches the skill, Claude loads the playbook and follows it.